**Connecting a GitLab repo to Claude Security: what do I type in, and does the URL format matter?**

You enter two things: the repository's https address and an auth token that can read the repository. This is how Claude Security (in beta on Claude Enterprise plans) connects to Git providers other than GitHub, including GitLab, Azure DevOps and Bitbucket.

The format does matter. Write the address in lower case, and leave out any user name, password, query or port. A correct address looks like this:

```
https://gitlab.com/group/project
```

If the URL you copied carries credentials or capital letters, clean it up first. The token is entered alongside the address, not embedded in it.